Artemis builds an AI-native security platform on Claude, and Anthropic's case study on the company reports that it delivered a 90% increase in detection coverage. The gain is tied to environment-specific detections, which are fitted to an individual customer's environment. Artemis builds and tunes these detections automatically from day one, according to the same case study.